**I need data from a small repository site that none of the Claude Science plugins cover. Is there any way to let Claude reach it, or am I limited to the plugin list?**

A site doesn't have to be covered by a Claude Science plugin, and how you open it up depends on your plan.

With Pro, Max, or Ultra, go to **Settings > Capabilities** and look for allowed websites or allowed domains. With Team or Enterprise, ask an Owner of your organization; searching scientific databases and other websites may not be available for every organization.

Once the change is made, ask Claude again. Claude Science is in beta and requires a paid Claude plan.